**Q: My remote session export quits after the first page**

I wrote `while body.get("has_more")` in Python for the Claude Compliance API remote sessions list, and it never fetches page two. What am I missing?

**A:** Session endpoints don't return `has_more`, so your condition is false immediately. That holds for local sessions, remote sessions and session messages. They paginate with an opaque `page` token: send `next_page` back unchanged, and finish when it is `null`. In this sketch, `fetch` and `handle` are your own request and processing functions:

```python
params = {}
while True:
    body = fetch(params)
    handle(body)
    if body["next_page"] is None:
        break
    params["page"] = body["next_page"]
```

JSON `null` arrives in Python as `None`, which is what the loop tests.